The prerequisites for becoming an Enterprise Frontier Safeguards (EFS) platform on Amazon Bedrock, a company that offers EFS to the customers it serves Claude to, are these five:

* An AWS account for the customers' traffic
* An AWS role with `sts:GetWebIdentityToken` and `sts:TagGetWebIdentityToken` among its permissions
* AWS CLI 2.42.0 or later
* An Anthropic organization, with the `ant` CLI signed in as an Organization Admin
* Permission from the company's Anthropic and AWS account teams to apply as a platform